**Q: I administer a Claude apps gateway. Will it tell me if I've botched the model list in a managed policy?**

For two specific cases, yes. Claude Code 2.1.284 added Claude apps gateway startup warnings about a managed policy's `availableModels` setting, the list of models that the policy allows. The first warning covers an `availableModels` list that is empty. The second covers a list that leaves out the model Claude Code starts on while setting neither `model` nor `enforceAvailableModels`. Because these are startup warnings, look for them when the gateway starts, then compare the policy's `availableModels`, `model` and `enforceAvailableModels` values against those two conditions.